Sixty to ninety minutes is how long a plant supervisor spends hand-assembling the morning production report from the same four or five exports, according to a skill in the Claude for Manufacturing plugin. To have that report waiting before the morning meeting, the skill chains three stages overnight: `data-consolidate`, then `daily-production-report`, then a publish step. The plugin labels this sequence Chain 3, and the skill that runs it is `morning-plant-pulse`, found in the `anthropics/claude-plugins-official` repository.